**Catch up (Claude Tag use case)**

"Catch up" is a use case of Claude Tag, which is Claude in Slack, reached by mentioning `@Claude`. Claude produces a summary of one of three things: a thread, a channel, or whatever is waiting on the person who asked. It is meant for anyone, not for one particular team. It requires no connections, meaning that an admin does not have to link any outside tool to the channel first.